# Timeline of a Zoom Meeting SDK Session on Windows, from Connectivity Check to Raw Video

This sequence arranges advice from the Zoom plugin's troubleshooting guide for the Zoom Meeting SDK on Windows in the order an application meets it.

**Before launch.** DNS resolution can be tested with `ping zoom.us` and `ping us01web.zoom.us`, and HTTPS connectivity with `curl https://zoom.us` and `curl https://us01web.zoom.us`.

**At initialization.** The application sets `initParam.strWebDomain = L"https://zoom.us"` on an `InitParam`. Any required proxy settings go in the same structure.

**When listeners are registered.** Four conditions keep callbacks working after `SetEvent()`. The listener is set before SDK methods are called. It is allocated with `new`, because the SDK manages its lifecycle. Its pointer stays valid and is not deleted early. The Windows message loop is running.

**At the join.** With JWT authentication, `joinParam.userType` must be `SDK_UT_WITHOUT_LOGIN`. A `JoinParam4WithoutLogin` struct receives `meetingNumber`, `userName`, `psw` (empty when there is no password), `isVideoOff` and `isAudioOff`, while `vanityID`, `customer_key` and `webinarToken` are set to `nullptr`. The struct is assigned to `joinParam.param.withoutloginuserJoin`, and `meetingService->Join(joinParam)` is called.

**After a successful join.** If raw video does not arrive, the guide offers a quick test that starts raw recording and then subscribes to a user's video:

```cpp
IMeetingRecordingController* recordingCtrl = meetingService->GetMeetingRecordingController();
recordingCtrl->StartRawRecording();

IZoomSDKVideoSource* videoSource = rawDataHelper->GetRawdataVideoSourceHelper();
videoSource->subscribe(userId, Raw_Video_On);
```